The returns-analysis skill in Anthropic's anthropics/financial-services repository instructs Claude to always present private equity returns both gross and net of fees and carry (carried interest), where applicable. It also tells Claude to ask about management rollover and co-invest if they are relevant to the deal, because both change the equity check.